**`CLAUDE_CODE_ATTRIBUTION_HEADER=0`**

`CLAUDE_CODE_ATTRIBUTION_HEADER=0` makes the Claude Code CLI omit the attribution block, the client name, version and conversation fingerprint that it otherwise prepends to the system prompt. Set it when a gateway must reshape system content. Anthropic and the cloud providers' Claude endpoints read the block for attribution, so omit it at the client instead of stripping or moving it in the gateway. The variable is for gateway and third-party caching compatibility. It isn't a privacy control: on a direct connection the full request goes to the Anthropic API either way. Auto mode classifier requests to `api.anthropic.com` can still keep the block.